Getting trapped in a polling loop, checking again and again on a build that was sent to the background, is the typical cost of writing a separate reflection program to enumerate members of the Anthropic Java SDK. In many environments that first build is slow enough to be backgrounded. The program also adds nothing, since the real Claude API code already gets its names checked when compiled. Any incorrect member appears as the Java compiler error `cannot find symbol`.